`/build-dashboard`, a skill in Anthropic's Data Analyst plugin (`data`), lays out its work as a seven-step workflow:

1. Understand the dashboard requirements.
2. Gather the data.
3. Design the dashboard layout.
4. Build the HTML dashboard.
5. Implement chart types.
6. Add interactivity.
7. Save and open the file.

Requirements and data come before any design or code, and saving and opening the finished file comes last.